# A request to the Entra administrator, annotated for Claude API federation

Developers who cannot create directory objects have to ask for them. This sample message requests what Workload Identity Federation (WIF) with the Claude API needs from a Microsoft Entra tenant.

> Our Azure services will authenticate to the Claude API with Entra-issued JWTs. Each service sends its JWT to Anthropic's `POST /v1/oauth/token` and gets back a short-lived `sk-ant-oat01-...` access token for calling Claude. We need one app registration and one service principal to act as the audience. Please run these Azure CLI commands, then send us `APP_ID` and the tenant ID.

```bash
APP_ID=$(az ad app create --display-name claude-api-federation --query appId -o tsv)

az ad app update --id "$APP_ID" \
  --identifier-uris "api://$APP_ID" \
  --set api.requestedAccessTokenVersion=2

az ad sp create --id "$APP_ID"
```

**If asked what each command does:** the first creates the registration, the second sets its identifier URI and requests v2.0 access tokens, and the third creates the service principal so that the audience resolves in the tenant.

**If asked why the URI does not name Anthropic's domain:** an `https://` identifier URI must belong to a domain verified by the tenant itself, which rules out `https://api.anthropic.com` in most tenants. The `api://<APP_ID>` form has no such obstacle.

**If asked where the tenant ID is:** the Azure portal lists it at **Microsoft Entra ID → Overview → Tenant ID**.

Two prerequisites fall outside this request. The Azure subscription must permit assigning managed identities, or configuring Entra Workload Identity for workloads on Azure Kubernetes Service (AKS). The developer also needs rights in the Claude Console to create federation issuers, federation rules and service accounts for the Anthropic organization.